# Decision Guide: Choosing an employment-legal Command

The employment-legal plugin belongs to Anthropic's Claude for Legal. Use this guide to match a task to a tool, and treat every result as a draft for attorney review.

**Is the plugin set up yet?**
If not, run `/employment-legal:cold-start-interview` first. It learns your jurisdictions and escalation rules.

**Is the question about bringing someone on?**
- For an offer letter or restrictive covenants, choose `/employment-legal:hiring-review`.
- For how to classify a proposed engagement, choose `/employment-legal:worker-classification`, which applies the state test.

**Is someone being let go?**
`/employment-legal:termination-review` reviews the termination and detects high-risk flags.

**Do you have a wage/hour or general employment question?**
Ask `/employment-legal:wage-hour-qa`, which provides jurisdiction-aware Q&A.

**Are you working on written policy?**
- To draft an employment policy with state supplements, run `/employment-legal:policy-drafting`.
- To see what changed in the handbook and how that affects the state supplements, the handbook-updates skill diffs the changes and flags the impacts. This skill has no slash command.

**Does the task involve employee leave?**
- A new leave goes into the leave register with `/employment-legal:log-leave`.
- A check of open leaves for deadline alerts is `/employment-legal:leave-tracker`.
- Recurring coverage comes from the scheduled leave-tracker agent, which monitors open leaves with hard deadlines once a week.